Who created, last changed or archived an Anthropic federation issuer, and when, can be traced with the Anthropic Terraform provider. The responsible actor appears as a tagged ID starting with `user_` or `svac_`, in `created_by_actor_id`, `updated_by_actor_id` or `archived_by_actor_id`. The matching times are `created_at`, `updated_at` and `archived_at`, all exposed by the `anthropic_federation_issuer` data source.

```hcl
output "last_update" {
  value = {
    updated_at          = data.anthropic_federation_issuer.idp.updated_at
    updated_by_actor_id = data.anthropic_federation_issuer.idp.updated_by_actor_id
  }
}
```